**Stytch MCP Server: password strength configuration tools**

The Stytch MCP Server, provided by the Stytch plugin in the Claude marketplace, gives AI assistants programmatic management of a Stytch Project. Two of its tools address the password strength configuration:

```
getPasswordStrengthConfig
setPasswordStrengthConfig
```

The tool beginning with `get` reads the configuration, and the one beginning with `set` sets it. These are the only two listed tools that concern password strength.